`workflow_run_phase_id` on `workflow_run.phase_started` identifies which phase of a dynamic workflow run has begun in Claude Managed Agents (beta), but the event includes no name. The name is in the `phases` list from `workflow_run.created`, where each declared phase has an `id`, a `name` and a `description`. Today the ID always matches an entry there; the API doesn't promise that, so keep a fallback. In Python:

```python
def phase_label(phases, workflow_run_phase_id):
    names = {p["id"]: p["name"] for p in phases}
    return names.get(workflow_run_phase_id, workflow_run_phase_id)
```